`token_provider` is an option passed when creating the SDK client for Claude Models on Google Cloud (Anthropic managed). It takes a function or token source that returns an access token. The client asks it for a token on every request, and caching and refreshing are up to the developer. Go is the exception, since its client caches the token until expiry. The names in other SDKs are:

- TypeScript: `bearerTokenProvider`
- C#: `GoogleCloudClientOptions.TokenProvider`
- Go: `TokenSource`
- Java: `.bearerTokenSupplier()`
- PHP: `tokenProvider`
- Rust: `Auth::token_provider()`